Reading a reorder recommendation, a parts counter supervisor notices two different daily sales rates for the same fast-moving item and suspects a mistake.

Both belong there. In the inventory-planner skill of Anthropic's small-business plugin, a line for an item running hot carries two labeled velocity rates, where velocity means units sold per day. The skill's example filter sells 4.1 a day over 28 days and 5.8 a day over 7 days.

Run-out is calculated on the fast rate, so 38 units on hand give 6.6 days of cover, because being late loses the sale. The order is sized on the slower 28-day rate, because a one-week spike is not a reason to buy a pallet. If the supervisor believes the spike is real, he can say so and the order gets resized in one step.